Seven core meeting features in the Zoom Windows Meeting SDK are one getter away from the meeting service, as mapped by the Zoom plugin in the knowledge-work-plugins repository from Anthropic. The waiting room uses `GetMeetingWaitingRoomController()`, participants use `GetMeetingParticipantsController()`, recording uses `GetMeetingRecordingController()` and chat uses `GetMeetingChatController()`. Screen sharing, video and audio use `GetMeetingShareController()`, `GetMeetingVideoController()` and `GetMeetingAudioController()`. Breakout rooms lie a level deeper, behind `GetMeetingBOController()` and a `GetBO*Helper()` call. All these paths begin at `IMeetingService`.

```cpp
IMeetingBOController* boCtrl = meetingService->GetMeetingBOController();
IBOCreator* creator = boCtrl->GetBOCreatorHelper();
```